**Briefing: the AgentsVerify plugin**

AgentsVerify is a plugin in the Claude marketplace on claude.com, listed at https://claude.com/marketplace/plugins/agentsverify. Its subject is email list verification, meaning the checking of addresses on a list before messages are sent to them.

*Stated purpose.* The listing describes the plugin in one sentence: "Verify email lists before outreach to reduce bounces and keep more valid contacts, including on catch-all domains." The sentence places verification ahead of outreach and names two aims, fewer bounces and more valid contacts retained. Both aims are the listing's own claims about AgentsVerify.

*Terms.* A bounce is an email message that comes back undelivered. A catch-all domain is one whose mail server accepts messages sent to any address at that domain, whether or not a matching mailbox exists. The listing names such domains explicitly as falling within the plugin's scope.

*Contents.* Under the heading "What's included", the listing shows a single item, labeled as a connector. That connector is named Agentsverify, with a lowercase "v", while the plugin's name is written AgentsVerify. The connector's entry says that it connects to `api.agentsverify.dev`.

*Access.* The listing page carries an "Add to Claude" link, which opens in a new tab.